**Does every bureau need its own organization in Claude for Government, or can we keep it simple?**

You can keep it simple: Claude for Government lets you run the whole agency as a single organization, which is a group of users sharing a pool of seats and a set of policies. You can also create one for each bureau, office, or program. Create more organizations when you need any of these:

- Separate billing accounts, so one group's usage never draws down another group's balance
- Separate usage reporting for each bureau or program
- Different product settings, seat tiers, or access rules for different parts of the agency